Two customers of a circuit-board design checker upload projects at the same moment, and both agents write their results to a folder named `output` on the one machine that runs all jobs. The reports come back mixed together. The developer's patch is to prefix every path with a customer number.

Self-hosted Claude Managed Agents (beta) has a deployment pattern that removes the sharing: sandbox-per-session. Every session gets a freshly started sandbox of its own. That sandbox can carry a separate filesystem, so the two `output` folders never meet. It can also have its own resource limits and network controls, which suits a product where one heavy board analysis shouldn't share a budget with every other job.

There are three ways to set the pattern up: Anthropic's Helm chart on Kubernetes, a spawn script called by the `ant` CLI, or an SDK poller.